**`cost.total_cost_usd`**

`cost.total_cost_usd` holds the cost of the current Claude Code session in US dollars. The value is an estimate. It arrives in the JSON that Claude Code passes on stdin to a status line script, which is the script whose output fills the customizable bar at the bottom of Claude Code. Because the number is already in dollars, a script only has to format it as currency. This Bash snippet, which needs `jq`, shows two decimal places:

```bash
COST=$(echo "$input" | jq -r '.cost.total_cost_usd // 0')
COST_FMT=$(printf '$%.2f' "$COST")
```